An auction house catalogs estate sales with a macOS 27 app. Its wish list has three items: write up two thousand lots in one overnight job, upload the appraisal guide once and refer to it afterward, and measure each prompt's size before sending.

On Claude Platform those needs correspond to batch processing, the Files API and token counting. None of the three is reachable from Claude for Foundation Models, the beta Swift package through which the app's `LanguageModelSession` talks to Claude. The package surfaces only what Apple's Foundation Models provider protocol can express, and that protocol has no representation for these features. The app can keep the package for interactive work, such as drafting one lot description with `respond(to:)`, but the three items have to be planned outside it. For direct Messages API access in another language, Anthropic provides the Client SDKs.